Legal reference material ages at different speeds. Statutes, rules and agency guidance change quickly (`regulatory`); court rules, filing procedures and related forms are `procedural`; clause libraries, formatting templates and house style are `stylistic`; and doctrinal primers, bar exam outlines and historical references shift over years rather than months (`stable`). When the right label is unclear, authors are told to choose the faster-moving one. Community skills for Anthropic's legal-builder-hub plugin (claude-for-legal repository) declare the label in `freshness_category`.

```yaml
freshness_category: procedural
```